February 2025 and July 2025 are the two cutoff dates attached to Claude Haiku 4.5. The later one, July 2025, marks the training data cutoff. The earlier one tells a developer up to what point Haiku 4.5's knowledge is at its most extensive and dependable, and it is called the reliable knowledge cutoff.